# Worked example: changing the scope of a Claude Tag authorization server

Dana, an organization Owner, connected `https://auth.example.com/oauth2/token` so that Claude Tag could obtain access tokens for an internal API. She now wants to request a different **Scope**. Changing **Resource**, **Scope** or **Allowed API paths** requires removing the server and connecting it again, so she prepares before removing anything.

She gathers values from four places:

| Where | What she copies |
|---|---|
| Her own records | **Resource**, **Scope**, **Allowed API paths** (not shown in the console) |
| The row in **Authorization servers** | Token endpoint, access bundle, allowed hosts, audience if shown |
| **Edit connection** dialog | **Methods** and **Path prefixes** limits |
| The connector's **Access from** table | Where the connection applies |

Next she checks that the bundle will be selectable. On the **Federated agent access** page she clicks **Connect an AWS role** under **Cloud roles**, since that dialog offers the same bundles. Her bundle appears in **Access bundle**, and she clicks **Cancel**. Had it been missing, or had no list appeared, the server would have needed another bundle.

Dana clicks **Remove**, then **Remove server**, and opens the connect dialog. She enters the same **Token endpoint**. The old row showed the audience `https://auth.example.com`, so she puts that in **Issuer URL**; with no audience shown, she would have left the field empty. She types the new scope, re-enters the other values and picks the original bundle, which keeps the `profile_id` in the tokens unchanged.

After **Connect server**, Claude can already use the connection in that bundle's places with no **Methods** or **Path prefixes** limits. Dana opens **Edit connection** immediately and restores them, making sure her prefixes cover every path she added to **Allowed API paths**.